Someone who needs a copy of Anthropic's compliance documentation, or who wants more detail than a list of credential names such as SOC 2 Type I & Type II or ISO 27001:2022, has one place to go. Anthropic, which maintains these credentials for commercial products like the Anthropic API and Claude for Work, directs both kinds of inquiry to its Trust Portal.